A new project manager at an engineering consultancy finds that the reasoning behind last year's design change is scattered. The decision sits in one system, the people who made it are named in another, and the process that followed lives somewhere else. He wonders whether any product pulls these threads together for both staff and the AI agents his firm is starting to use.

Glean's listing in the Claude Marketplace claims to address this. It says Glean connects company knowledge, people, decisions, and workflows across systems. The stated purpose is to give employees and AI agents the context they need to get work done. Both audiences are named, so in Glean's description the same connected context serves a person like him and an agent working on his behalf.